`error.details.error_code` is the field in the response body where the Claude API's Delete External Key endpoint (a beta organization endpoint) places its endpoint-specific error codes. Those codes are `external_key_in_workspace_policy`, with HTTP status 400, and `sandbox_egress_restricted`, with HTTP status 403. Besides these, the endpoint can return the general HTTP errors that apply to any Claude API method.